Claude Code users who work with SingleStore can get a hosted MCP connection, a way to explore database schemas, read-only Starter queries, and helpers for local work in Docker from a single package. That package is the SingleStore plugin, which appears in the Claude plugin marketplace. It is made by SingleStore itself and is described there as the company's official plugin for Claude Code.